**Claude Cowork: What It Is and Who It Is For**

Claude Cowork is a version of Claude with three defining abilities. It reads and writes files on the user's computer, it uses the work apps the user has connected, and it runs multi-step tasks on the user's behalf.

Anthropic's Claude Cowork product guide explains the product by setting it against most AI tools, which it calls conversational. With a conversational tool, a person asks a question in a chat window and receives an answer. Turning that answer into a deck, a doc, a spreadsheet or a sent email remains the person's job. Claude Cowork, in the guide's words, is "built for the work, not just the answer."

One practical result the guide claims is a shorter distance between "I need to do this" and "it's done." It says the effect is especially strong for recurring work that never quite justifies its own tool, and it gives four examples: weekly updates, meeting prep, catch-ups and triage.

The guide's intended readers are analysts, PMs, operators, researchers, marketers and recruiters, along with anyone else whose day is spent moving information between systems. It tells those readers that by the end they will have three things: a working understanding of Claude Cowork, six workflows to try today, and pointers for going deeper.